**Q:** math-olympiad plugin: what checklist does the cleanup agent follow when polishing a verified proof?

**A:** The Presentation Pass Prompt, in the math-olympiad plugin from Anthropic's claude-plugins-official repository, has a fresh subagent work through six questions in this order:

1. Hindsight shortcuts: is there a much shorter argument now that the key step is known?
2. Overkill: is any bound or construction stronger than needed?
3. What to cut: which steps verify without illuminating?
4. Lemma granularity: which lemmas should be inlined and which should stand alone?
5. Order: main statement, then the key idea, then the details.
6. Step names: number each step and name it.

After those six, the subagent outputs clean LaTeX using the skill's template.